# Testing a custom skill for Claude: the stages and why they differ

A custom skill is a folder with a `SKILL.md` file whose frontmatter holds a `name` and a `description`. Claude reads the description to decide when to load the skill. Testing one proceeds in five stages: check the files, try the skill in Claude Code if you have it, upload it, confirm that Claude loads it, and finally measure whether Claude's output improves. The first two stages need no upload.

## Stage one: the files

Four checks come before the ZIP is uploaded. The author reads `SKILL.md` for clarity, then verifies that the description accurately reflects the situations in which Claude should use the skill. Next, every file that the skill refers to must be confirmed to exist. Last, the frontmatter is validated.

## Stage two: a local trial in Claude Code

Claude Code can load a skill from the local machine. Copy the skill folder into `~/.claude/skills/`, which leaves the instructions at this path:

```text
~/.claude/skills/my-skill/SKILL.md
```

Then start `claude` in any project. That directory is one of several sources, since Claude Code also loads skills from a project's `.claude/skills/` folder and from plugins.

Two tests are available once the session is running. Typing `/my-skill` runs the skill directly. Describing a task that the `description` covers, and watching whether Claude uses the skill, tests whether Claude selects it unprompted. When Claude fails to pick it up on its own, the description is the part to revise.